Installing only the main Anthropic SDK leaves a Go or Java project one piece short for Claude Models on Google Cloud (Google managed). Go needs `go get github.com/anthropics/anthropic-sdk-go/v2` plus `go get github.com/anthropics/anthropic-sdk-go/v2/vertex`. Java, whether built with Maven (shown here) or Gradle, needs `anthropic-java` together with `anthropic-java-vertex`.

```xml
<dependency>
    <groupId>com.anthropic</groupId>
    <artifactId>anthropic-java</artifactId>
    <version>3.27.0</version>
</dependency>
<dependency>
    <groupId>com.anthropic</groupId>
    <artifactId>anthropic-java-vertex</artifactId>
    <version>3.27.0</version>
</dependency>
```